**Timeline: Claude Docs, Claude Slides, and Claude Design after beta**

Anthropic's changelog announcement about Claude Docs, Claude Slides, and Claude Design describes one set of changes already made and two dates that follow. In order, they are these.

**At the announcement.** Anthropic said that all three products were out of beta and available on every plan. That availability extends to the Free plan. Anthropic also said that Claude Design, which had existed as a standalone product with its own site, had moved into Claude.

**October 15.** On the Enterprise plan, Docs, Slides, and Design turn on by default on this day, according to Anthropic. The date covers all three products together, and it was stated for Enterprise specifically. It marks when the default changes on that plan, which is a separate matter from availability, since the announcement already counted every plan as having the products.

**December 14, 2026.** The standalone Claude Design site at claude.ai/design stays up until this date. Anthropic summarized the change by saying that "standalone Claude Design folds into Claude by December 14." Until then, the standalone site remains up even though Claude Design has already moved into Claude.

The two dates differ in scope. October 15 concerns three products on one plan, Enterprise. December 14, 2026 concerns one product, Claude Design, and the site where its standalone version has been reached.